**Q: Could a plan from `k12-lesson-plan-creation` send me hunting for supplies or texts I don't have?**

The "classroom-ready" rule in the skill's output contract (Anthropic's repository anthropics/k12-teacher-skills) is written against that: the lesson must run on what the teacher already holds. Every item in the plan's Materials list has to be one of three things. It can be a page the package ships, equipment the classroom has, or a sourced resource with its access path stated. Stating the access path means giving the exact title and source, plus a link when one could be confirmed. Anything harder to get stays out of the lesson unless the teacher steered toward it. A printable that the lesson depends on ships with the package.